`write-pod-listing` is the single-product skill of the Print on Demand Listings for Etsy plugin for Claude. It writes an Etsy title, 13 tags and a description for one print on demand product, for example a Printify T-shirt, mug or poster. After the seller gives approval, the skill saves the text to Printify.